For a real estate listing writer built on Claude, a developer keeps a spreadsheet that predicts when encrypted records leave the company's bucket. His formula starts counting on the day a listing is published, often a week after Claude drafted it.

That is the wrong starting point. The records are Sealed Safety Data from Enterprise Frontier Safeguards (EFS, in beta): prompts, responses, and model reasoning, encrypted in Anthropic's format. Their retention period, the limited time that they stay in the customer's bucket, runs from the moment the customer sends the request and lasts up to 28 days.

He should use each request's send time in the formula, and treat the result as the end of the period rather than an exact removal time. Google Cloud Storage lifecycle rules act on an object's age, and on Claude Platform with Amazon S3, old versions and some objects stay longer.